# Troubleshooting: Claude Code cost figures don't match our bill

**Symptom: `/usage`, the status line, or OpenTelemetry show amounts that differ from what the organization pays.**
List price is the default basis for every cost figure Claude Code shows developers. An organization on contracted rates should expect a mismatch until an administrator puts those rates in the `modelPricing` managed setting.

**Symptom: an administrator deployed `modelPricing`, but nobody knows whether it took effect.**
Run `/usage` in a session that has received the managed settings and read the `Estimated cost` line of the Session block. The note `at your organization's configured rates` confirms the setting loaded. If the note is absent, check that the session has the managed settings and that Claude Code is v2.1.242 or later, the minimum version for this setting.

**Symptom: a markup isn't working.**
The `multiplier` field takes a number under 1 for a flat discount and a number over 1 for a markup, but the markup case has a higher version floor: v2.1.271. The other field, `overrides`, lists per-million-token rates model by model and can be used alone or together with `multiplier`.

**Symptom: the `/model` picker still shows list prices.**
This is expected. The per-million-token prices in that picker remain at list price even while `modelPricing` is active.

**Symptom: the totals are close to the invoice but not identical.**
Figures calculated from your configured rates are still estimates.

**Symptom: the invoice didn't change after a discount was entered.**
It won't. `modelPricing` controls the numbers Claude Code displays and exports, and it has no effect on the amount Anthropic bills.